**Did the delete command actually run?**

You paused an agent on a self-hosted Claude Managed Agents server just as it issued a command to delete files, and the history shows the call as interrupted. That label isn't proof. A queued command or file write can be started by any worker during `pausing`. One already running usually ends immediately, or in roughly 30 seconds with a responsive worker, on the release's sandbox images, while other workers may finish it. The response to running and queued commands is to stop the sandbox and verify the effects of the final tool calls.